Claude Platform on AWS, Claude Models on Google Cloud (Anthropic managed), and Microsoft Foundry on Microsoft Azure are the three cloud platforms for Claude that Anthropic operates. Two more are partner-operated: Claude Models on Google Cloud (Google managed) and Amazon Bedrock on AWS. Amazon Bedrock is documented under two names, Claude in Amazon Bedrock (`bedrock-mantle`) and Claude on Amazon Bedrock (`bedrock-runtime`).